`DIR/round{r}_ledger_block.md` is the file in which the judge of the math-proof siege skill writes only round r's new claims-ledger lines, one per line (`DIR` is the run directory). The plan brief allows these forms:

```
PROVED: one-sentence claim — locator
REFUTED: one-sentence claim — locator
OPEN: one-sentence claim — locator
RETRACT 4: one-sentence reason entry 4 no longer stands
```

The locator is the stem of the result file, for example `round2_q3`.